**The address is corrected and she is still locked out**

An accountant named Beatriz writes to her admin, Jun, for the third time. Jun has confirmed that OneLogin now provisions her Claude seat with the right email, yet she still can't log in to the company's Enterprise organization.

When emails are updated in SCIM (the provisioning that creates seats from OneLogin profiles) but a person still can't log in, Jun checks for two leftovers of the email mismatch. One is a rogue free organization, created when someone landed on a free personal account while organization creation wasn't restricted. The other is a ghost account, originally provisioned with the wrong email and still occupying a seat. Anthropic Support cleans up both. Beatriz also clears her browser cookies for claude.ai and retries through single sign-on. These steps apply to Enterprise plans and Console organizations using SCIM provisioning.